Tier 1, the accidental class of preserved-thinking breaks on the Claude API, covers two causes. The first is a system prompt re-rendered with per-request content such as a date, a counter or live state. The second is drift introduced when messages make a round trip through an SDK or the app's own domain model. On models with preserved thinking, such as Claude Fable 5.1, either change invalidates the `thinking` blocks that follow it. The fix is to remove the edit, since nothing about the product needs it.